A newsroom developer has finished routing a photo-archive MCP server through the paper's Claude Enterprise MCP tunnel, but reporters can't use it in claude.ai yet. The server's OAuth sign-in uses an authorization server that Anthropic can reach.

What's missing is a custom connector, which an Owner or Primary Owner adds. The developer sends the Owner the connector URL, the authentication settings to choose, and any OAuth client ID. The Owner then does the following:

1. In claude.ai, go to **Organization settings > Connectors** and click **Add** or **Add connector**.
2. Select the custom connector option, and select **Web** if the dialog asks for a type.
3. Enter the connector URL, check or enter the name, and choose the authentication settings.
4. Leave **Tunnel OAuth configuration** off and click **Add**.

Testing the tunnel with a tool call then confirms that the route works.